**Does `content_scan` hold a plugin's whole scan history? I expected an array of runs.**

It holds one scan, not a list. In the Claude Enterprise Plugins API, `content_scan` on a plugin is a single object with three fields, `status`, `assessment`, and `reason`, and it applies to the served version (the one members get). If that version was never scanned, the whole field is `null`.

When a version has several scans, the API reports the newest one that completed, provided one exists. A later scan that is still `processing`, or one that ended as `errored`, does not displace it. So a plugin can read `completed` while a more recent scan is running or has ended in an error.